**What triggers `has already been redeemed; retry without it`**

```text
fallback_credit_token: has already been redeemed; retry without it
```

This 400 error marks a second attempt to redeem a token that came from a message thread. Such a token works once. It belongs to fallback credit, the Claude Platform beta in which a refusal's token keeps a retry on another model from paying to cache the conversation again. As the message itself says, the next step is to send the request with the token removed.